**Generating Claude Code productivity reports with Linear**

To see what an automated productivity report on Claude Code usage looks like, a reader can open `sample-report-output.md`; to generate such reports, the prompt template is in `report-generation-prompt.md`. The reporting works through an integration with Linear. Both files are part of anthropics/claude-code-monitoring-guide on GitHub, the repository of the Claude Code ROI Measurement Guide, a guide to measuring return on investment that lists automated reporting among its included topics.